**Writing a dollar cap as cents for an agent session**

A $5 spend cap on a Claude Managed Agents (beta) session is written `"500"`, because the unit is the US cent. By the same rule $1.25 becomes `"125"` and half a dollar becomes `"50"`. Dollars-and-decimals notation like `"25.00"` is refused, and the digits have to form a positive whole number without leading zeros. Quoting the value as a string keeps float rounding away from it. These rules govern the `amount` inside the budget's `max_list_cost` object.

```python
max_list_cost = {"amount": "125", "currency": "USD"}  # $1.25
```